**I'm new to Claude extensions. The iMessage one works inside Apple's own Messages app, so I assumed it was an official Apple product, or at least Apple-approved. Is it?**

It is neither. The Claude marketplace listing for Read and Send iMessages says plainly: "It is not affiliated with or endorsed by Apple Inc." The extension does work with Apple software, since it lets Claude send, read and manage messages through the Messages app by way of macOS automation features. It also relies on macOS security prompts to get your explicit permission before accessing Messages or Contacts. Using those parts of macOS does not mean that Apple is affiliated with the extension or has endorsed it.